In an old runbook for a campground reservation system, a new engineer finds the words `bedrock-mantle` and `bedrock-runtime` and wonders whether they refer to two different vendors. She also has to report whether the setup can host agents and how big a request may be.

Both names belong to Amazon Bedrock, an AWS platform for Claude that is partner-operated rather than run by Anthropic. Its documentation comes in two parts: Claude in Amazon Bedrock (`bedrock-mantle`) and Claude on Amazon Bedrock (`bedrock-runtime`).

Claude Managed Agents is available through Amazon Bedrock, so agents are an option there. Bedrock limits requests to 20 MB, far below the 128 MB that the first-party Claude API allows for Messages, and Bedrock's documentation has the current value. She should also avoid confusing it with Claude Platform on AWS, the separate, Anthropic-operated AWS offering.